**Just cloned a template with `agents/`, `skills/`, `environments/`, `memory_stores/` and `deployments/` folders. What single command sets it all up?**

From the repository root, pass the directory to `ant apply` (`ant` CLI 1.30.0 or later):

```bash
ant apply .
```

This applies the whole project, creating the Claude API agents, skills, environments, memory stores and deployments that the files describe. Where files refer to each other by relative path, the command works in dependency order and fills in the real IDs. In an interactive terminal, you approve the plan first. Afterward, the lockfile `claude-lock.json` has an entry for every file in the project. Commit it so that later runs update these resources instead of creating them again.